**Q: Adding a global flag to `ant` and filling in a Go SDK param struct. Any repo-specific review traps?**

Each task has one, listed under "This repository's own rules" in the REVIEW.md of anthropics/anthropic-cli. For a new or changed global flag, the tests have to set it both before and after the subcommand, and reviewers report the change as Important if they don't cover both positions. For the struct, reviewers report as Important a constant field such as `Type` set on a Go SDK param struct when the SDK's doc comment says the field can be elided. Check that doc comment, and leave the field out where it says so.